**Q: I committed a couple of things after my Claude Security scan stopped, and now it won't continue. Have I lost the findings it had already verified?**

Not if they were recorded. The Claude Security plugin's continue-scan recipe compares HEAD with the commit that was scanned. When they differ, Claude tells you both commits, says that `/claude-security continue the scan` works again once HEAD is the scanned commit, and stops. If the scan's run directory, `runDir`, holds `votes.json`, Claude also says that the findings verified so far are kept until then.

Two related cases also end in a stop. If git fails, Claude relays what it printed and says the command works again once git can read the repository. If Claude Code refuses the git command, Claude says so, and that the command works again once you allow it.